**Q: I built a React text area where typing @ brings up an autocomplete for files. It looks fine, but I'm tired of poking at edge cases by hand. How would I hand that to Claude?**

Set up Claude with computer use, the feature that lets it control a desktop and browser, in an isolated environment. Then give it specific test cases. For an @-mention component, a list like this works:

1. Verify that typing "Did you read @" displays autocomplete options.
2. Test that pressing Enter properly adds a mention to the text area.
3. Check that pressing backspace after adding mentions shows the autocomplete list in the correct position.

Claude works through each case systematically, taking screenshots, interacting with the interface and documenting what happens. Review its findings and confirm important ones manually.